On the Founder stage at Code with Claude, the agenda scheduled a Japanese-language session from two people at Tsukumo Labs Inc. The listed speakers were Sumiki Hori and Hitoshi Tsuyuki. Their company's work centers on specs, reviewed specifications derived from opt-in desktop traces and run as Claude-powered agents, and their session carried the title "The last mile is the spec".